Pairing the third result with the third request is a bug in code that uses the Claude Message Batches API, because the order of results is arbitrary. A program translating product descriptions could attach text to the wrong product this way. The safe method is to label every request with a custom ID and look results up by that label. In the Go SDK the label is the `CustomID` field.

```go
req := anthropic.MessageBatchNewParamsRequest{
    CustomID: "product-317",
    Params: anthropic.MessageBatchNewParamsRequestParams{
        Model:     "claude-opus-5-6",
        MaxTokens: 16000,
        Messages: []anthropic.MessageParam{
            anthropic.NewUserMessage(anthropic.NewTextBlock("Translate to French: oak desk with two drawers")),
        },
    },
}
```